**Governance in Workato's platform**

Workato's platform has enterprise governance already built in, according to Anthropic's case study. Three elements are named: verified user access with role-based controls, rate limiting, and full recipe lifecycle management. The case study says these controls ensure that Claude can operate safely at scale, and it states the goal as making AI agents powered by Claude a natural extension of how enterprises already orchestrate their operations.